**Q: If I'm tiering a history lesson and the Learning Commons connector is on, can Claude skip the lookups when it already knows the standard?**

No. The `k12-lesson-differentiation` skill, in Anthropic's k12-teacher-skills repository, adapts an existing lesson into below-, at- and above-level versions. For Social Studies lessons, its instruction to Claude about the Learning Commons Knowledge Graph (KG), the connector that supplies academic standards, reads: "Call all queries before drafting. Not calling when connected is a critical failure." The lookups therefore come first, and drafting begins only after they are done. This requirement applies whenever the connector is connected. When it is not, the skill has a separate fallback in which Claude works from best knowledge and says so in a footer on the teacher plan.